A test engineer for a bike-shop support bot wants to see how the bot copes when a Claude API request goes out with a nonstandard version header. The first idea is to edit the installed library's files.

The Anthropic Python SDK supports header overrides without patching. It normally sends `anthropic-version` itself, and two options replace the value: `default_headers` on the client applies to all requests, and `extra_headers` applies to one.

```python
from anthropic import Anthropic

client = Anthropic(
    default_headers={"anthropic-version": "My-Custom-Value"},
)

# Or per request
client.messages.with_raw_response.create(
    max_tokens=1024,
    messages=[{"role": "user", "content": "Hello, Claude"}],
    model="claude-opus-5-6",
    extra_headers={"anthropic-version": "My-Custom-Value"},
)
```

`with_raw_response` gives access to the raw HTTP response, including its headers. Overriding default headers carries a risk: types might be incorrect, and the SDK might behave in other unexpected or undefined ways. The per-request form confines the override to the test call.